**Authenticating a command-line lookup of an RBAC Role**

From a terminal, a Claude Enterprise organization can fetch one RBAC (role-based access control) Role by sending its API key as a Bearer token. The key follows the word `Bearer` in the `Authorization` header, and the role's ID ends the URL on `api.anthropic.com`:

```bash
curl https://api.anthropic.com/v1/organizations/rbac_roles/$RBAC_ROLE_ID \
    -H 'anthropic-version: 2026-10-21' \
    -H "Authorization: Bearer $ANTHROPIC_API_KEY"
```

This curl command calls the Claude API's beta Get RBAC Role endpoint, which is restricted to Claude Enterprise.